**Q: Choosing between platforms for a new project, and scheduled deployments in Claude Managed Agents are a must-have. Does picking Claude Platform on AWS rule them out?**

It doesn't. Scheduled deployments, a feature of Claude Managed Agents, became available on Claude Platform on AWS on October 14, 2026. Any comparison chart that marks them as missing there reflects the situation before that date.

Note the product name when you compare options. The announcement was about Claude Platform on AWS. Claude in Amazon Bedrock is listed as a separate platform and wasn't part of it.